A logistics company has Claude condense delivery complaints in nightly bulk runs. Its Go worker resends every failed item unchanged, and the same handful fail night after night with only the word "failed" in the log.

The Claude Message Batches API reports why a request failed. In the Anthropic Go SDK, such a request appears as an `anthropic.MessageBatchErroredResult`, and the API error is nested at `r.Error.Error`, which has a `Type` and a `Message`:

```go
switch r := result.Result.AsAny().(type) {
case anthropic.MessageBatchErroredResult:
    fmt.Printf("[%s] %s: %s\n", result.CustomID, r.Error.Error.Type, r.Error.Error.Message)
}
```

Here `result` is an item from `client.Messages.Batches.ResultsStreaming`. When `r.Error.Error.Type` is `"invalid_request_error"`, the request has to be fixed before it is resubmitted. The worker should pull those items out of its automatic resend and log `r.Error.Error.Message` next to the `CustomID`, so a developer can correct them.